The thread of a workflow run, in a Claude Managed Agents (beta) session with async tools, is treated like a subagent's thread with two additions. First, a stop other than the budget fails the thread, ends its scripts and closes its open calls, even those that wait on the developer. Second, the server ends the scripts and closes their calls when it accepts the thread's result. Once the server has archived the thread, a result sent for one of those calls can return 400.